`Marina_Berths.Claude` is the name a developer at a boat-mooring reservation service pencils in for a Google Cloud Storage bucket, with `google-marina-data` as a fallback. The bucket is for customer-owned storage, part of Enterprise Frontier Safeguards (beta) on Claude Platform, and the name goes into `bucket_name` when the Admin API registers an External Storage, Anthropic's record of the bucket.

Neither candidate is valid. The first uses capitals, an underscore and a dot, while only lowercase letters, digits and hyphens are allowed. The second starts with `goog` and contains `google`, and each of those is forbidden. A valid name is also 3 to 63 characters long, with a letter or digit at both ends, as in `acme-claude-retention`.

Borrowing the name of a bucket the service already has won't work either. The name must be new, because the Terraform file from the Claude Console creates the bucket.